**Q: My MCP server is a Python script, `weather.py`, that I run with `uv`. What exactly do I write so Claude for Desktop can start it?**

Add this entry to `claude_desktop_config.json`, Claude for Desktop's configuration file, replacing the placeholder with the absolute path of your project folder (macOS/Linux form shown):

```json
{
  "mcpServers": {
    "weather": {
      "command": "uv",
      "args": [
        "--directory",
        "/ABSOLUTE/PATH/TO/PARENT/FOLDER/weather",
        "run",
        "weather.py"
      ]
    }
  }
}
```

Claude for Desktop learns two things from it. There is a Model Context Protocol (MCP) server named "weather", and it is launched with `uv --directory /ABSOLUTE/PATH/TO/PARENT/FOLDER/weather run weather.py`. On Windows, write the path with double backslashes or forward slashes. The `command` field may need the full path to `uv`. Save the file and restart the app to finish.